**Long sessions in Claude Code: scoping and steering**

A quick task in Claude Code follows a short cycle: the user asks, Claude works, and the user checks the result. A refactor across a dozen files or a new feature can take hours, and the more steering Claude needs along the way, the longer the work drags on. Two habits keep such sessions under control. The first is to scope the work before Claude starts. The second is to steer Claude while it runs.

Scoping is the job of plan mode. In this mode Claude is told to carry out its research without editing source files. It reads the code, works out which changes are needed, and returns a plan for review. That plan deserves a full reading, not a skim, because a more thorough plan means fewer surprises during execution. Where a step is wrong or absent, the user asks Claude to add it in the right place. Revising a plan costs far less time than letting Claude run unchecked and repairing the result.

Steering begins once Claude is working, and one of its tools is compaction. The `/compact` command produces a summary of the conversation, makes that summary the new context, and deletes the old messages. Room opens up in the context window, so Claude can keep going. Compaction carries a risk: if the summary leaves out something important, Claude can drift off course. For that reason the command is best run with instructions after it that say what the summary should keep.